An engineering manager finds that when Claude Code builds dynamic workflows that spawn agents, the agent counts are larger than he prefers. He also wants to trace what a single workflow run did in his team's telemetry.

Claude Code 2.1.202 added a setting for the first need. In `/config`, "Dynamic workflow size" controls how large Claude generally makes dynamic workflows, with small, medium or large agent counts. It is an advisory guideline, not an enforced cap, so he should not rely on it as a hard limit.

For tracing, 2.1.202 added two OpenTelemetry (OTel) attributes to telemetry emitted by workflow-spawned agents:

```
workflow.run_id
workflow.name
```

With these attributes, a workflow run's activity can be reconstructed from OTel data.